**Decision guide: does the MongoDB plugin for Claude match the task?**

A developer who works with MongoDB and is browsing the Claude plugin marketplace on claude.com can compare a task with the uses that the MongoDB plugin's listing names.

| If the task is to... | The listing's matching phrase is... |
|---|---|
| reach a MongoDB database | "Connect to databases" |
| look through what is stored | "explore data" |
| administer collections | "manage collections" |
| improve how a query performs | "optimize queries" |
| have code written | "generate reliable code" |
| follow recommended approaches | "implement best practices" |
| build something beyond the basics | "develop advanced features" |

**When the task is in the table.** The listing names it as one of the plugin's purposes. These phrases are the listing's claims about the plugin.

**When the task is not in the table.** The description ends with "and more," which leaves room for further uses without identifying them.

**When the question is what the plugin contains.** It pairs two things, an MCP Server and Skills, which the listing writes as "MCP Server + Skills." MCP is short for Model Context Protocol. Someone looking for either component for MongoDB work finds both in this one plugin.

**When the question is its standing.** The marketplace entry describes it as the official Claude plugin for MongoDB.